**Q: Do I need `set -g mouse on` in tmux to scroll Claude Code in fullscreen with the mouse wheel? I remember a notice telling me so.**

No. The mouse wheel scrolls in Claude Code's fullscreen mode without this tmux setting:

```
set -g mouse on
```

You remember the notice correctly: Claude Code used to show a tmux notice saying that the mouse wheel needs that setting in fullscreen. Claude Code 2.1.326 (November 16, 2026) removed the notice, because the wheel scrolls without it. You don't have to add the line to your tmux setup just to get wheel scrolling in fullscreen.